**Didn't Ambral's CTO just use one Claude model for everything and start from a plan?**

No on both counts. As described in Anthropic's November 2025 article on YC startups, Jack Stettner's Claude Code workflow at Ambral used two models across three phases, with research first. In the research phase, Opus 4.1 produced a long research document, and subagents (helper agents given their own tasks) researched multiple areas of the codebase in parallel. For planning, Opus 4.1 created a Markdown plan with discrete phases, which Stettner revised by chatting with Opus or editing the file by hand. Sonnet 4.5 then implemented each phase. "I think the most important thing is doing research before you plan," Stettner said.